**`Result` in MCP 2026-07-28**

`Result` is the interface that defines the common result fields in version 2026-07-28 of the Model Context Protocol (MCP) schema. It has an optional `_meta` field of type `ResultMetaObject` and a required string field named `resultType`. An index signature, `[key: string]: unknown`, allows further keys alongside those two named fields.

```typescript
interface Result {
  _meta?: ResultMetaObject;
  resultType: string;
  [key: string]: unknown;
}
```